**Storage window and chat artifacts, by version**

The **Storage** window in Claude Desktop on third-party (3P) treats a chat's artifacts differently from automatic deletion of idle sessions. In Claude Desktop 20.10192.0 or later, the window deletes the artifacts of an inactive chat even if they're still in use, which automatic deletion doesn't do. One kind of artifact is spared: in Claude Desktop 20.3155.0 or later, an artifact that another chat, a task, or a Code session has also changed stays, as it does when the user deletes the chat.